Building a roadmap or a product requirements document (PRD) that rests on what customers have said is a purpose claimed by the Unwrap plugin in the Claude marketplace. The wording on the Unwrap listing, which presents the plugin as a way to search and analyze customer feedback, is: "Use your customers feedback to build data backed roadmaps, PRD's, and more!"